**Q: Odd one here. Our collector shows failed EDR installs from Claude Desktop but never a successful one. The pipeline keeps only error-level records to cut noise. Could that be it?**

Very likely. Claude Desktop reports a successful EDR (endpoint detection and response) sensor install in Claude's virtual machine as `lam_vm_edr_extension_install_completed`, and that event has severity `info`. An OpenTelemetry collector pipeline that keeps only `error` records throws it away, while `lam_vm_edr_extension_install_failed`, at severity `error`, passes through. Filter on the event name instead of on severity, keeping both names. Also check versions: before Claude Desktop 5.1231.0, the completed event needs `otlpDesktopLogLevel` at `info` or `debug` to reach the collector at all.